**Letting a button in your app hand work to Claude**

Priya built an interactive shopping list for her grocery service's MCP server, and it already renders inside Claude. Her users look at the list and then retype its contents into the chat to ask for meal ideas. She wants one button that does the asking for them.

An MCP App that renders in Claude can send Claude a message from its view. A view is one rendered instance of the app's UI in Claude. This fits moments when a user acts in the app and needs Claude to do something, such as clicking a button that asks Claude to plan dinners from the list. Priya's view script calls `app.sendMessage` from the MCP Apps SDK when the button is clicked. Claude acts on the message only with the user's agreement, so her users stay in control of what gets asked.